`save_to(path)` in the Anthropic Rust SDK writes a file downloaded from the Files API to `path`, and it overwrites whatever is already there. For that reason the developer should pick `path` deliberately instead of reusing the downloaded file's own name. The method is called on the result of `download`, which fetches a file that Claude created:

```rust
client.files().download(file_id).await?.save_to(path).await?;
```